**Questions developers ask about editing prompts to cut Claude costs**

These answers assume an eval-driven cost-reduction search in which the model has already been chosen and the prompt is the lever being worked.

*My prompt audit found a long list of problems. Is the prompt what I am paying for?*

That is not established yet. An audit tells you what is wrong with the prompt, and only measurement tells you what those defects cost. A badly written prompt can sit next to a bill that is driven by something else, so run the cleaned version on the eval and compare costs.

*If the model ignores an instruction, deleting it should change little. What about instructions it follows?*

Those may not carry the cost either. One prompt-cleanup experiment ran an engagement census, a check across runs of which instructions the agent actually acted on. A forced-reasoning ritual was ignored completely, while an instruction to write plan files was genuinely obeyed in 17 of 20 runs. Deleting all of that scaffolding saved nothing. "Models ignore dead text" covers the ritual but understates the result, because the instruction that was followed was not where the money went either.

*How should I use an engagement census, then?*

Read it as evidence about which text influences behavior. It doesn't price that behavior, and the 17-of-20 instruction shows that a high obedience count and a zero saving can occur together.

*Can every quality failure be fixed with better wording?*

No. In measured cost-reduction work, one newer model had a failure mode that was not prompt-addressable at all. Allow for the possibility that a failure on the frozen model will survive every edit.